**Q: I'm new to Claude Code mods. I want a few sessions to update one shared counter file with `$.fs.write`. The write swaps the file in one step, right?**

It doesn't. In the Claude Code mods API, the `$` methods that a mod's hooks call, `$.fs.write` is not atomic. It replaces the file's content in place, which means another process that opens the file at the wrong moment can read a partly written version.

A counter that several sessions update is exactly the case to keep out of a file written this way. Put data that several sessions change in `$.store` instead. To see its methods, search the mods type declarations for the namespace followed by a colon and a brace, as in `store: {`.